**Q: Budget review tomorrow. What's the price tag and the gain for putting Claude Fable 5.1 behind Claude Opus 5.5 as a second opinion on coding tasks?**

Expect about 3.5 points for about 3.5 times the money, going by Anthropic's internal 370-task agentic-coding benchmark. In this arrangement the executor is the model doing the task, and the advisor is the model it consults. A Claude Opus 5.5 executor at `high` effort with the released Claude Fable 5.1 as advisor scored 90.1% at $2.92 USD per attempt. The baseline for that comparison is Claude Opus 5.5 alone at its default effort, `medium`, which solved 86.6% at $0.84 per attempt. Both ran September 19 to 20, 2026, with five attempts per task. One task failed its setup check in the pairing, so 1,845 attempts were scored.